Requests for flow fields, generative art, algorithmic art or art created using code have a matching skill in the Claude marketplace. It produces the art with p5.js, and its listing names two features of the approach: seeded randomness and interactive exploration of parameters. That skill is algorithmic-art, one of those included in the Document Skills plugin.